**Where does SystemMessageParam go in the list?**

*Claude C# SDK. Can I put a `SystemMessageParam` anywhere in `Messages`, say first, or after Claude's reply?*

No, its position is constrained. A `SystemMessageParam`, the type for adding a system instruction partway through a conversation, belongs directly after a user message. From there, two layouts are valid:

- It is the final entry: user message, then system message.
- An assistant turn follows it: user message, system message, assistant turn.

Neither of your placements fits, because in both cases the entry before it is not a user message. If the newest entry in your history is Claude's reply, add the next `UserMessageParam` first and the `SystemMessageParam` after it. The request's top-level `System` value stays as it was.